A team lead at a research lab has been tracking who administers each Workspace in a shared note that people forget to update. Today she needs to know for certain what role a particular analyst holds in the experiments Workspace.

The Claude API can report it directly. She calls the Get Workspace Member endpoint with the Workspace ID and the analyst's user ID:

```bash
curl https://api.anthropic.com/v1/organizations/workspaces/$WORKSPACE_ID/members/$USER_ID \
    -H 'anthropic-version: 2026-10-21' \
    -H "Authorization: Bearer $ANTHROPIC_API_KEY"
```

In the returned `WorkspaceMember` object, the field to read is `workspace_role`, which gives the user's role in that Workspace. The documented example shows `"workspace_role": "workspace_admin"`. She can then correct the shared note from whatever value her own call returns.